A cache pre-warm on the Claude API (a request with `max_tokens: 0` that fills the prompt cache ahead of real traffic) can succeed and still leave behind an entry that no later request reads. One cause is a mismatch in settings between the warm-up call and production calls. Cache hits depend on an identical rendered prefix, and two request settings end up inside the rendered prompt: the `thinking` configuration and the `effort` value in `output_config`. Sending other values for either one in the warm-up can therefore waste the cache-write charge.